**Q: I'm tidying up our onboarding wiki, which links to the Claude Console in a dozen places using the old Anthropic domain. Are those links dead now?**

They still resolve. On January 12, 2026, the Claude Console moved to `platform.claude.com`, and `console.anthropic.com` began redirecting there automatically, so existing bookmarks and links kept working. Anthropic made the move as part of its Claude brand consolidation. For a wiki you're editing anyway, `platform.claude.com` is the address to write, since it is the Console's home. The developer documentation lives alongside it at `platform.claude.com/docs`, a documentation platform that launched on November 19, 2025.